**Troubleshooting: the federation variables are set, but the CI job still uses the old Claude API key**

*What you see.* A CI job builds the Anthropic Python client with no arguments and has the Workload Identity Federation (WIF) variables injected, including `ANTHROPIC_FEDERATION_RULE_ID` and `ANTHROPIC_IDENTITY_TOKEN_FILE`. WIF swaps a signed token from your identity provider for a short-lived Anthropic token. Calls to the Claude API succeed without any warning, yet the static key appears to be doing the authenticating.

```python
from anthropic import Anthropic

client = Anthropic()
```

*Confirm it.* From inside the job, run the CLI command below, which names the credential source that won. SDK debug logs are an alternative.

```bash
ant auth status
```

*Why it happens.* The SDK checks five tiers and stops at the first one that yields a credential:

1. Constructor arguments
2. `ANTHROPIC_API_KEY` / `ANTHROPIC_AUTH_TOKEN`
3. An explicit `ANTHROPIC_PROFILE`
4. The federation environment variables
5. The implicit active profile

A forgotten `ANTHROPIC_API_KEY` matches at tier 2, so the SDK never reaches tier 4, and it does so silently.

*When this is expected.* In a migration without downtime, you first configure federation beside the existing key and check that the federation rule matches the job's token. At that stage `ant auth status` is supposed to report the key.

*Fix.* Finish the migration in order. Remove `ANTHROPIC_API_KEY` from every place that injects it: CI secrets, the container environment and shell profiles. Run `ant auth status` again and check that the federation source now wins. Only after the job is running on the federated token should you delete the key, which you do on the API keys page of the Claude Console (`platform.claude.com/keys/api-keys`).